**Q: What keys can go in a `fallbacks` list entry? I tried giving the backup model its own system prompt and got a 400. Also, does the list always run to the end?**

An entry in a server-side fallback list (beta, Claude API) accepts five keys: `model`, `max_tokens`, `thinking`, `output_config` and `speed`. Anything else, including `system`, returns a 400 error, which explains what you saw. The `system` field carries over from the original request.

The list can stop early even when models keep refusing. Some refusal categories are excluded from server-side fallback. When either the requested model or one of the fallback models refuses with an excluded category, the API returns that refusal to you and doesn't try the remaining entries.